**If two chart lines are too close to tell apart, won't Claude just sound unsure? I've been treating a confident answer as a good sign.**

Confidence was no guide in the Claude Cookbook's zoom tool notebook, which sets its model to `claude-fable-5`. Its demonstration problem asks whether Widget-A or Widget-E is higher at month 48, where the lines sit roughly 8 pixels apart beside a crossing. Without the tool, Claude confidently answered Widget-A and was wrong in 36 of 40 attempts (90%). With the tool, which returns magnified crops from the full-resolution image, it zoomed in repeatedly with ever tighter crops and correctly answered Widget-E in 40 of 40 attempts (100%). These were repeated runs of one problem, separate from the notebook's single-pass benchmark results.